**Tracing a generated file back to its chat**

To learn which chat a file made by the assistant through tool use belongs to, request its metadata from the Claude Compliance API at `GET /v1/compliance/apps/chats/generated-files/{claude_gen_file_id}`. The answer is a single value, so a file used by several chats is reported with just one of those chats. A file with no recorded chat yields null. The response field that carries this information is `claude_chat_id`.